OAuth bearer tokens carrying the `org:admin` scope authenticate every call to the Workload Identity Federation (WIF) endpoints of the Claude Admin API, which cover service accounts, federation issuers and federation rules. Admin API keys are refused on these endpoints, whether the request reads or writes. The scope does not lift every limit. A caller authenticated by OAuth may create or modify a federation rule only when the rule's `oauth_scope` is `workspace:developer` or `workspace:inference`.